**Which models qualify for Claude Code's classifier-reviewed mode**

Claude Opus 4.6 or later, Sonnet 4.6 or later, Haiku 5.5, and the Fable models are the models that can run in Claude Code without routine permission prompts while a classifier checks their actions. No plan and no provider is excluded. A version condition does apply on Bedrock, Agent Platform, Foundry, and Claude apps gateway sessions: Haiku 5.5 needs Claude Code v2.1.293 or later there, while Opus 4.6 and Sonnet 4.6 need v2.1.328 or later. These are the plan, provider, and model requirements for auto mode.